# Anatomy of an Amazon Bedrock memory version

In the beta Managed Agents API on Amazon Bedrock, a memory version describes one write to a memory inside a memory store. The List Memory Versions endpoint returns objects like this one:

```json
{
  "id": "memver_011CZkZBJq5dWxk9fVLNcPht",
  "content": null,
  "content_sha256": "ba7936d94c84d948a2232088f78228f175df6a8353b2d5bc9228eee5794a0024",
  "content_size_bytes": 28,
  "created_at": "2026-03-15T10:00:00Z",
  "created_by": {
    "session_id": "sesn_011CZkZAtmR3yMPDzynEDxu7",
    "session_thread_id": "sthr_011CZkZVWa6oJjw1rgXZpnBt",
    "tool_use_id": "sevt_011CZkZHLu7fYzm1hXNPeRjv",
    "type": "session_actor"
  },
  "memory_id": "mem_011CZkZ9X2dpNyB6YbtxvB6e",
  "memory_store_id": "memstore_01Wf3kQ8tZxB2mVr7HcJ4aNd",
  "operation": "created",
  "path": "/preferences/formatting.md",
  "redacted_at": null,
  "redacted_by": null,
  "type": "memory_version"
}
```

Identity comes from `type`, always `"memory_version"`, and three IDs: the version's `id` (`memver_...`), its `memory_id` (`mem_...`) and its `memory_store_id` (`memstore_...`). The write itself is described by `created_at`, `created_by` and `operation`, and `redacted_at` and `redacted_by` record any redaction.

Four fields describe the memory's state as of that version. Alongside `content` sit `content_sha256`, a SHA-256 digest written as 64 lowercase hex characters, and `content_size_bytes`, the byte count. The digest and the size become `null` for a `deleted` operation or a redacted version. `path` is where the memory lived when the write happened, and redaction sets it to `null`.

The author in `created_by` is one of five kinds of actor. In the example it is a `session_actor`, meaning that an agent wrote through a memory tool. That actor carries the session's ID (`sesn_...`), the ID of the thread whose agent made the call (`sthr_...`) and the `id` of the call's `agent.tool_use` event (`sevt_...`). The other four are a `person_actor` with `issuer` and `subject`, for someone signed in through an identity provider; a `role_actor` with `arn` and `role_id`, for an IAM role; an IAM user; and a `root_user_actor` with `arn`, for an AWS account's root user. Redaction leaves `created_by` as it was.